A robotics team has a Rust service in which Claude launches physics simulations lasting several minutes each. They want Claude to inspect logs with other tools during a run. Async tools on the Claude Messages API make that possible: the simulation call gets an immediate result marked as running, and the final numbers follow in another `tool_result` for the same call.

The Rust SDK builds a client with 10 retries, useful for riding out a short overload:

```rust
anthropic::ClientBuilder::from_env().max_retries(10).build()?
```

The wait tool, which Claude calls once it has nothing else to do or say until a result arrives, is added with:

```rust
.add_tool(WaitTool20261101::new().max_wait_seconds(600))
```

The immediate running result comes from the tool call itself, with the application's own text in place of the dots:

```rust
call.result("...").status(ToolResultBlockParamStatus::Running)
```

The simulation tool's definition stays as it was.